No connectors are required to get a code review from Anthropic's Engineering plugin. Given only a pasted diff, a pull request URL or a pointer to files, the plugin can check style (naming, structure, readability), correctness (edge cases, error handling, race conditions), performance (N+1, memory leaks, complexity) and security (OWASP top 10, injection, auth), returning actionable suggestions with code examples. This is the standalone mode of the code-review skill in anthropics/knowledge-work-plugins, the mode that always works.